**Paging through Claude Code on a keyboard with no `PgUp` or `PgDn`**

A MacBook keyboard has no dedicated `PgUp`, `PgDn`, `Home` or `End` keys, yet the scroll shortcuts in Claude Code's fullscreen rendering (research preview) rely on them. The arrow keys supply them when you hold `Fn`. To scroll up half a screen you need `PgUp`, produced by `Fn+↑`, and to scroll down you need `PgDn`, produced by `Fn+↓`. `Home` comes from `Fn+←` and `End` from `Fn+→`. Be aware that adding `Ctrl` to `Fn+→` doesn't get through to Claude Code on macOS.